**Q: I expected to configure SSO in the Claude for Government organization setup wizard, but I can't find a form for it. How do my people end up in my organization?**

Single sign-on and provisioning aren't configured in that wizard. In Claude for Government, your tenant administrator sets up both. Members appear in your organization once they sign in through the tenant's identity provider, with one condition: the tenant administrator's routing rules have to send them to your organization. So if a colleague has signed in and still isn't listed in your organization, the routing rules are worth raising with your tenant administrator.